A voice-notes app with a Go backend adds a short system instruction, "Be brief.", to its beta requests. It builds the block with the same text helper used for user turns, and on v2 of the Claude API's Go SDK that helper's block is the wrong type for a system message.

System messages in v2 have their own content types. Outside beta, `SystemMessageParam.Content` is a `[]TextBlockParam`. In beta, `BetaSystemMessageParam.Content` is a `[]BetaSystemMessageParamContentUnion`, a union that can carry `text`, `tool_addition` and `tool_removal` blocks. `NewBetaSystemMessage`, which creates a beta system message, expects blocks of that union type.

The block passed to `NewBetaSystemMessage` is rewritten by setting the union's `OfText` field:

```go
// Before
anthropic.NewBetaTextBlock("Be brief.")

// After
anthropic.BetaSystemMessageParamContentUnion{OfText: &anthropic.BetaTextBlockParam{Text: "Be brief."}}
```